**Q: I've set up plenty of MCP integrations, and they often turn out to be read-only. Does Runway Dev let an agent create and remove Model Routers, or only view them?**

It covers both viewing and changing. The Runway Dev plugin in the Claude marketplace has five tools for Model Router configurations, which are among the resources a coding agent can manage in your Runway Dev account:

- `create_model_router`
- `get_model_router`
- `list_model_routers`
- `update_model_router`
- `delete_model_router`

The `get_` and `list_` tools are the viewing side, and the other three create, update and delete routers. Note that `list_model_routers` is plural while the remaining four names use the singular. The plugin also lets an agent inspect recorded task-routing decisions, and its skills include guidance on integrating Model Routers. A Runway Dev account is needed to access these project resources.